Qonto reported three speed gains from its Claude-powered agents in Anthropic's case study. Bank transfers were sent 2X faster, with no beneficiary search, amount entry or reference copying. Client invoices took 3X less time to create, and payroll ran 5X quicker. In each case the customer gave approval before money moved or an invoice was sent.